A release manager wrote a Claude Code plugin with a script that watches deployments, and he wants each user to supply their own setting for it. He puts a plugin option reference in the monitor's command and gets:

```text
Monitor "deploy-status" from plugin deploy-tools references ${user_config.*} in its command. The substituted value would be passed to a shell. Monitor commands cannot safely reference ${user_config.*}; have the monitor script read the value from a config file or prompt instead.
```

A monitor's command goes to a shell, where a configured value containing `$(...)`, backticks, or `;` would run as code. Claude Code v2.1.207 and later therefore refuses to start the monitor, even if no value is configured yet, since the check runs on the command template. He fixes it by removing `${user_config.KEY}` from the monitor command and having the monitor script read the value from a config file.